A print sheet measuring 4x6 in or 10x15 cm is an optional extra for anyone making a passport or ID photo from their MegaScenes library. It comes in addition to the passport or ID photo, and it is produced by the Passport & ID Photo plugin listed in the Claude marketplace.